**`AgentDefinition` field names in the Python Claude Agent SDK**

`AgentDefinition`, the class that describes a subagent, departs from normal Python naming. Its multi-word fields, for example `disallowedTools` and `mcpServers`, are spelled in camelCase rather than snake_case. The reason is that they match the wire format. Options on `ClaudeAgentOptions`, such as `allowed_tools`, appear in snake_case in the same program.

```python
from claude_agent_sdk import ClaudeAgentOptions, AgentDefinition

options = ClaudeAgentOptions(
    allowed_tools=["Read", "Grep", "Agent"],
    agents={
        "reviewer": AgentDefinition(
            description="Reviews code.",
            prompt="You review code.",
            disallowedTools=["mcp__*"],
        ),
    },
)
```